**Q: Someone told me path variables in a Claude Code skill only work in the markdown body, never in the YAML header. Is that right?**

No. Claude Code substitutes `${CLAUDE_SKILL_DIR}` (the folder holding `SKILL.md`) and `${CLAUDE_PROJECT_DIR}` (usually the directory the session started in) in two places: the skill's markdown content, and Bash rules in the `allowed-tools` frontmatter field. A rule like this gets the real path filled in:

```yaml
allowed-tools: Bash("${CLAUDE_SKILL_DIR}/scripts/render.sh" *)
```

Plugin skills get two more variables in those same two places: `${CLAUDE_PLUGIN_ROOT}`, the plugin's installation directory, and `${CLAUDE_PLUGIN_DATA}`, its persistent data directory. Those two are substituted only when the skill belongs to a plugin. In the frontmatter, the Bash rules of `allowed-tools` are where these variables apply.